# Side by side: the two Python SDK calls for the ZDR eligibility list (beta)

Platforms use Anthropic's eligibility list to check which end customers qualify for zero data retention (ZDR). Two beta requests on the Claude API retrieve it: one finds the newest version, the other fetches its file.

```python
import anthropic

client = anthropic.Anthropic()

page = client.beta.user_profiles.eligibility_lists.list(
    policy="efs_edc_20261119",
    limit=1,
)
for version in page.data:
    print(version.id, version.file.size_bytes, version.file.sha256)

file = client.beta.user_profiles.eligibility_lists.download(
    "elst_011CZkZEw1jJdr7oATSiWoB2"
)
file.write_to_file("eligibility_list.csv")
```

| | `.list()` | `.download()` |
| --- | --- | --- |
| Input | `policy` and `limit` | A version's `id` |
| Output | `data` entries with `type` `eligibility_list`, `id`, `policy`, `file`, `created_at`; also `next_page` | The CSV file |
| 404 | Check acceptance of the terms and the credential's organization | Find the newest version again and use its ID |
| 403 | Credential lacks developer role or higher | Same |
| 503 | Try again | Same |

The same status code, 404, points to different causes. On the listing call, verify that the Platform Zero Data Retention terms were accepted and that the credential comes from the organization that serves end customers, allowing a few minutes for access. Take a lasting error or an empty `data` list to the account team. If end customers apply to Anthropic directly, the platform isn't given the list and should expect this 404.

The download has two further rules. An organization can download up to five times a minute; past that, a 429 error comes back and the caller waits 60 seconds. The saved file is usable only after its size equals `size_bytes` and its SHA-256 hash equals `sha256`. If either is off, the entire file is downloaded again.